Someone who wants to look up and compare Canadian mortgage rates while working in Claude can find a plugin built for that purpose in the Claude marketplace. The plugin is focused on Canada, and its stated aim is to surface the country's best mortgage rates for comparison. It is called Ratehub Mortgage, it can be added to Claude, and its page is claude.com/marketplace/plugins/ratehub-mortgage.